**Q: Quick check: `/memo` is for internal analysis, and `/research-start` only gives leads I can't treat as authority. Correct?**

That's correct for the legal-clinic plugin in Anthropic's anthropics/claude-for-legal repository. A student runs `/memo` when a case needs to be analyzed internally, and the output is a memo in IRAC format with the research gaps flagged. The `/research-start [issue]` command is for the beginning of legal research. It returns a roadmap made up of statutes to check, case law areas and search terms. The plugin's ramp onboarding skill describes the roadmap's contents as "leads, not authoritative cites", which means the student still does the research and verifies each citation before using it.